**Setting up webhook delivery for MCP events on the client side. Do I have to create the signing secret myself?**

Only if you want to. In the example Python client SDK of SEP-3415 (MCP Events Extension, non-normative appendix, created 2026-10-05), webhook delivery, where the server POSTs signed events to a callback URL, is configured with a `WebhookConfig` on the client:

```python
client = MCPClient(
    server_url="...",
    webhook=WebhookConfig(
        url="https://proxy.example.com/hooks/client123",
    ),
)
```

The `webhook` setting is optional, and it is global to the client, so you don't repeat it for each subscription. The secret works differently: the SDK generates a `whsec_` secret per subscription. To supply your own secrets, pass `secret_provider=...` in place of relying on the generated ones.